A civil rights clinic professor wants to read every transition note before a new student sees it, because he has watched errors in notes get passed along. If his clinic selected the formal review queue as its supervision style in `CLAUDE.md`, the `/semester-handoff` skill in the legal-clinic plugin of Anthropic's claude-for-legal repository does this for him. Every handoff memo goes into the review queue before it is released to the incoming student. The queue is handled through `/supervisor-review-queue`, which receives handoff memos for professor approval when formal review is enabled. For each memo the professor has three options: approve it, edit it, or return it. The incoming student receives the memo only after it has passed through that queue, which is the check the professor was asking for.